**Briefing: Harvey's Deployment of Claude**

*The company.* Anthropic's customer case study lists Harvey as a small company in the legal industry, based in North America, that uses the Claude Platform. Harvey builds a domain-specific AI platform and integrates Claude's reasoning into it, helping law firms and Fortune 500 enterprises with contract analysis, due diligence and litigation.

*The performance result.* On BigLaw Bench, Harvey's proprietary benchmark of real-world legal tasks, Claude posted one of the highest scores, according to Harvey. Niko Grupen, the company's Head of Applied AI, described Claude as "one of the highest performing models on our evaluations." No particular Claude model version is identified in the case study.

*The rollout.* Integration across Harvey's enterprise platform took less than one month. "Initial feedback from beta testers has been quite strong," Grupen noted.

*The constraints.* Speed came alongside stringent enterprise requirements. The deployment had to satisfy three kinds of demands:

- security and privacy standards;
- strict compliance protocols;
- significant capacity rolled out across multiple regions, in accordance with local data processing requirements.

*The partnership.* The case study attributes the swift implementation to Harvey's technical capabilities and to Anthropic's support throughout the process. Grupen called working with the Anthropic team "a real delight" and said Harvey had support from day one, from leadership all the way to the implementation team. He added: "We're a company that moves at the speed of light, and having a partner that's in the trenches with us goes a long way."